**Q: Why do scope and custodians carry an `[SME VERIFY]` tag in the litigation-legal legal-hold skill, and how does it pick custodians?**

The skill in anthropics/claude-for-legal gives a reason with each tag. For scope, too broad is an operational burden and too narrow is a spoliation risk. For custodians, the people likely to hold responsive material, it says the list is the difference between defensible preservation and a gap argument. It suggests names from `internal_owners` in the matter's `matter.md` and from common roles: the business lead, an HR partner if the matter concerns employment, and the CISO if it concerns data. It then drafts the notice to each custodian using the house template from the plugin's `CLAUDE.md` if one is configured, and its default template otherwise.